**Q: My logs of Claude's web searches are full of scraps like `C to` and `day"}`. How do I get the search phrase as a whole?**

Those scraps are fragments of one JSON object. In a Messages API stream, the `server_tool_use` block for a web search call opens with `"input":{}`, and the real input follows in `input_json_delta` deltas, each with a `partial_json` string. Anthropic's Claude Opus 5.6 example sends these seven values:

```text
""
"{\"query"
"\":"
" \"weather"
" NY"
"C to"
"day\"}"
```

The first is empty and the second is `{"query`, so a fragment isn't complete JSON by itself. Concatenate them in arrival order and you get `{"query": "weather NYC today"}`. Parse and log the joined string once that block's `content_block_stop` event arrives.